A hiking club's trip planner has its own trail lookup tool, which returns links to ranger station pages. The developer assumed she would need a second tool to download those pages. Members also write things like "find the park's article on bear canisters" with no link at all.

Claude's web fetch tool, added to a Messages API request for a supported model such as `claude-opus-5-6`, handles the first case. It retrieves full content from webpages and PDFs, and Claude fetches when a request points at a specific page or document. A URL that a member pastes counts, and so does a URL returned in a previous tool result.

The unlinked article needs one more piece. Claude can fetch a named resource (an article, README, pricing page or documentation section) when the web search tool is also enabled, because search lets Claude locate the page first.